The finished deliverable in Claude Cowork is the artifact Claude produces, not the chat. Claude makes changes to the files on the user's computer. Once Claude is done, there are two ways to look at the result: preview the file in the app, or open it from the user's folder, where the file also lives.